The office manager at a small dental practice orders gloves and masks from one regular supplier, and now and then makes a one-time purchase from an unfamiliar shop. He wants a fresh virtual card for each kind of purchase, and he also has a dozen existing cards whose settings need changing together.

For both jobs he can use the Privacy.com plugin for Claude. It lets users create new virtual cards of two named types, Merchant-Locked and Single-Use, and it lets them manage card settings in bulk, all from Claude. He adds the plugin through the "Add to Claude" link at claude.com/marketplace/plugins/privacy. Among its tools are create_card for new cards, and update_card_spend_limit and update_card_memo for the settings on cards he already has.